**So a self-hosted worker syncs memory on a background timer every 15 seconds? And do files the agent deletes disappear from the store too?**

No timer is involved. On `EnvironmentWorker`, the SDK helper for self-hosted Claude Managed Agents (beta), `memory_sync_interval` (TypeScript: `memorySyncIntervalMs`; Go: `MemorySyncInterval`) is the minimum gap between two syncs of the attached memory stores while the session runs. The default gap is 15 seconds. The worker checks whether it has elapsed after each call to a tool that runs in your sandbox.

Deletions have a separate option. `memory_sync_deletions` (TypeScript: `memorySyncDeletions`; Go: `MemorySyncDeletions`) determines whether a file that the agent deletes from the local copy is deleted from the memory store as well.